**I validate tool inputs before running them. When validation fails on a Claude API tool call, say `location` is absent, who do I tell?**

Tell Claude. If your code finds an invalid tool call, such as one that lacks a required parameter, answer it with a `tool_result` that states what is wrong and carries `"is_error": true`. Claude can then try the call again with corrections. For a `get_weather` tool whose schema requires `location`, the `user` message could be:

```json
{
  "role": "user",
  "content": [
    {
      "type": "tool_result",
      "tool_use_id": "toolu_01A09q90qw90lq917835lq9",
      "content": "Missing required parameter: location",
      "is_error": true
    }
  ]
}
```

The error text is yours to write. The `tool_use_id` must be the `id` of the `tool_use` block that failed your check.